The General Approach subsection (9.4.1) that Anthropic's clinical-trial-protocol skill writes into a protocol pre-specifies covariates: age, sex, the baseline value of the primary endpoint, stratification factors, and other relevant covariates. It also names checks for model assumptions. Normality is examined with the Shapiro-Wilk test and Q-Q plots, homogeneity of variance with Levene's test, and proportional hazards with Schoenfeld residuals. If an assumption is violated, the plan turns to transformations or nonparametric tests. The skill is part of the anthropics/healthcare repository.